**Admin** and **Developer** are the two choices on the Claude Platform on AWS service page in the AWS Console when you open the Claude Console. Pick one and click **Sign in**. The AWS Console issues a JWT and sends you to `platform.claude.com`, where a first-time visitor's user is provisioned just-in-time. The resulting session is scoped to the Claude Platform on AWS organization, and the sidebar shows **Account managed by AWS** at its bottom-left.